**We haven't hooked up our HR system and I've never entered any leaves. Does the leave tracker in Anthropic's employment-legal plugin just give up?**

It asks you for data. The `leave-tracker` skill in the Employment Counsel plugin (`employment-legal`) covers the case where two conditions both hold: no HRIS (HR information system) is connected, and no file exists at this path:

```
~/.claude/plugins/config/claude-for-legal/employment-legal/leave-register.yaml
```

In that situation the skill tells Claude to prompt the attorney with two options. One is to upload a leave spreadsheet. The other is to add entries with a separate command, `/employment-legal:log-leave`. The prompt applies only when both the HRIS connection and the `leave-register.yaml` file are missing.